A training coordinator brought his Claude Desktop work to a new computer from a zip file. His workspace for onboarding courses shows up by name, and he wants to be sure that Claude follows its standing directions and reads its course files before he starts chatting.

In Claude Desktop on third-party (3P), an export saves a user's data to a zip file on the old device, and an import loads it on the new one. Projects move this way, but two steps remain for the user on the new device. First, he opens the project's page and accepts the project's instructions, and he repeats this for every imported project. Second, to use a project's files in Chat, he adds the project's folder again, even when the files themselves came along in the export.